**Could someone rank the current Claude models by price, with Claude Opus 5 in there for reference?**

Here they are from highest to lowest, as base input and output prices per million tokens:

| Model | Input | Output |
| :---- | :---- | :---- |
| Claude Fable 5.2 | $8 | $40 |
| Claude Opus 5 (legacy) | $5 | $25 |
| Claude Opus 5.6 | $4 | $20 |
| Claude Sonnet 5.6 | $2 | $10 |
| Claude Haiku 5.5 | from $0.10 | from $0.50 |

Only Claude Fable 5.2 costs more than the legacy Claude Opus 5. The Claude Haiku 5.5 figures are starting prices. Size limits don't follow price: all five models have a 1M-token context window and a 128K-token max output on the synchronous Messages API.